**The Console tab in the MCP Inspector**

The Console tab of the MCP Inspector displays the `stderr` output of a stdio MCP server, meaning a server that the Inspector spawns as a process. It exists in the web UI, and in the terminal interface (TUI) it is reached with the `o` key. Most stdio servers write their diagnostics to `stderr`, which makes this tab the first thing to read when a connection fails for no visible reason.